Setting a variable to null and saving did nothing: the old guidance for a dental supply company's Slack assistant was still there. The developer's client had dropped the null field from the request.

The guidance is a Bundle's instructions in the Claude Tag API, which is in beta and available only to Claude Enterprise organizations. To change them, send `instructions` (`Instructions` in C# and Go) to Update Bundle. The result depends on the value in the JSON body:

- Text replaces the instructions, with no trimming.
- An empty string or `null` clears them.
- A field that's left out changes nothing.

Some clients omit a `null` field, which turns a clear into the third case. An empty string avoids that problem:

```json
{ "instructions": "" }
```

Because text isn't trimmed, leading and trailing white space is sent as part of the replacement.